Dario, an operations analyst at a publisher, wants one Claude spending total per day from September 1, with as little setup as possible.

His organization's existing tooling uses the legacy `GET /v1/organizations/analytics/cost_report` (Claude Enterprise plan, API key with `read:analytics`). A start time is enough:

```bash
curl -G https://api.anthropic.com/v1/organizations/analytics/cost_report \
    -H 'anthropic-version: 2026-10-21' \
    -H "Authorization: Bearer $ANTHROPIC_API_KEY" \
    -d 'starting_at=2026-09-01T00:00:00Z'
```

`curl -G` sends the `-d` value as a query parameter on a GET request. `starting_at` is an inclusive, timezone-aware RFC 3339 timestamp. It must be no earlier than 2026-01-01T00:00:00Z and, on the first page, on a UTC day no more than 456 days before the current one. With nothing else set, `bucket_width` defaults to `1d` and no grouping applies, so each day has one total. `ending_at` defaults to the earlier of now and `starting_at` plus 31 days. New integrations should use `GET /v1/organizations/analytics/cost` instead.